**OAuth tokens just refresh on their own, don't they? I haven't configured anything for that on our self-hosted Claude Managed Agents server.**

On a self-hosted server, refresh depends on one piece of configuration: OAuth token refresh needs an allowed host. You have to allow the host of the token endpoint, which is the address that the refresh goes to. Without that, the token can't be refreshed, and the agent loses access when the token expires. Because the loss comes at expiry, a quick test with a fresh token may not reveal the gap. Allow the token endpoint's host for each OAuth integration that your agents use.